Agreements and contract templates each give their name to a pair of tools in one Claude marketplace plugin. The template pair is `list_contract_templates` and `start_contract_template`, while the agreement pair is `create_agreement` and `download_agreement`. A fifth tool, `update_form_field`, sits in the same toolset. The plugin that supplies all five is LinkSquares, which brings contract lifecycle management and contract intelligence into Claude.